**I stored a session ID yesterday. How do I check that Claude Managed Agents session's state and usage from Python, and can I see my other sessions?**

Both are beta calls under `client.beta.sessions` in the Anthropic Python SDK. `retrieve` takes a `session_id` and returns that session's details, which include `status` and `usage`. `list` returns sessions and can be called with no arguments:

```python
import anthropic

client = anthropic.Anthropic()

session = client.beta.sessions.retrieve(session_id="sesn_011CZxAbc123Def456")
print(session.status, session.usage)

sessions = client.beta.sessions.list()
```

Replace the `sesn_...` value with the ID you stored. Use `retrieve` when you know which session you want, and use `list` when you don't have an ID at hand.